**`sendCommand`: broadcast and targeted forms**

`sendCommand` on the Zoom Video SDK command channel for Linux takes a recipient as its first argument and the message as its second. Passing `nullptr` broadcasts the command to all participants. Passing a user pointer makes it a targeted send that reaches only that one user. The Zoom plugin's Linux command-channel example shows both forms:

```cpp
sendCommand(nullptr, msg)  // broadcast
sendCommand(user, msg)     // targeted
```